Message Batches API pricing on Claude Platform is 50% of standard Messages API prices. The discount comes with a different way of working, because processing is asynchronous. An application submits a batch, which is a group of Messages API requests, and gets no answers at that moment. It fetches the results in a separate step once processing has ended. The endpoint for submitting is `POST /v1/messages/batches`.